The stop-reason-based tool use loop for Claude on Amazon Bedrock scales well as an application gains tools. The loop sends messages, stores Claude's reply, runs tools when the stop reason is "tool_use", and exits on any other stop reason. Because that logic is not tied to one specific tool, the same loop handles any combination of tool calls and direct responses when more tools are offered.